The sandbox network proxy is a component of Claude Code's Bash sandboxing that runs on your computer and checks each host against your allowed and denied domains. Sandboxed commands connect through it because, by default, the operating system blocks their direct network connections. A host is a website or server named by its domain, such as `example.com`. One warning applies: the proxy checks hostnames, which can leave room for domain fronting.